**Context compaction, prompt caching and extended thinking**

These three features are built into Claude Managed Agents sessions. Context compaction means the API automatically condenses session history when the context approaches its maximum, which keeps the interaction going. Prompt caching stores historical tokens that repeat, reducing both processing time and cost; the price of a cache read differs by model. Extended thinking is on by default, and its progress is signaled by `agent.thinking` events, which carry no thinking content.